On December 22, 2026, a marketing manager on Claude Pro reaches her five-hour limit. A colleague told her a prompt would appear offering to clear it, but she sees nothing of the kind. She has usage credits turned on.

That setting can explain it. In the Holiday 2026 usage promotion, plans that started before December 21, 2026 at 10am PT get one limit reset, but people with usage credits turned on may not be offered the reset when they reach a limit. The reset is still available to her. She opens **Settings > Usage** in Claude and uses it from there. That page is on web, desktop and mobile, so her phone works as well as her laptop. She needs to do it by December 24, 2026 at 11:59pm PT, after which an unused reset expires.